Messages API support for the Files API has the status Available, on all models, across three Claude platforms: the Claude API, Claude Platform on AWS, and Claude Models on Google Cloud (Anthropic managed). The Files API keeps an uploaded file in Anthropic's storage and identifies it by a unique `file_id`. A Messages request on any of these platforms places that ID in a `document`, `image` or `container_upload` block instead of carrying the content again. The chosen model still has to support the type of file being referenced.